**Publishing SPIRE signing keys over HTTPS**

For discovery-mode Workload Identity Federation with the Claude API, a SPIRE trust domain's discovery document and signing keys (JWKS) need an HTTPS endpoint. A load balancer can terminate TLS for that endpoint, or the service behind it can do so with built-in ACME support. That service is the OIDC Discovery Provider, and its `acme` block configures the second option in `oidc-discovery-provider.conf`:

```text
domains = ["oidc-discovery.prod.example.com"]

server_api {
    address = "unix:///run/spire/sockets/private/api.sock"
}

acme {
    email        = "platform@example.com"
    tos_accepted = true
}
```